**Q: I maintain services in Python, TypeScript, C# and Go. Do I have to learn four different ways of calling Claude?**

The syntax differs, but the Claude API quickstart program follows one pattern across those four Anthropic SDKs:

1. Create a client.
2. Send a single Messages API request with three inputs: the model (`claude-opus-5-6`), a max tokens value (1000), and a messages list that contains one user message.
3. Iterate over the content blocks in the response, printing the text blocks and skipping any others.

What changes is naming. The request method is `client.messages.create` in Python and TypeScript, `client.Messages.Create` in C#, and `client.Messages.New` in Go. The token setting is spelled `max_tokens` in Python and TypeScript and `MaxTokens` in C# and Go.